To take Claude Cowork away from temporary staff, an administrator named Omar created a "Restricted" role with Cowork off and assigned it to the temps' group. The temps still have Cowork.

Custom roles on Claude Enterprise plans are additive. A member whose role is "Custom" and who belongs to several groups gets the union of the permissions from all of those groups' roles. If any role grants a feature, the member has it, so one role can't remove what another role grants. The temps are also in a company-wide group whose role includes Cowork. Omar has to make sure that none of their roles grants it, for example by turning Cowork off in the company-wide role and granting it through a role for permanent staff.

Mobile app restrictions are the exception: if any of a member's custom roles restricts mobile apps, that restriction applies.